**Q: Our export repeats the operator's username on every row, so I figured each ASM measurement should carry it too. Is that right? And where does a reviewer go?**

Individual measurements are the wrong place for it. According to the field classification guide of the instrument-data-to-allotrope skill (Bio-Research plugin, anthropics/knowledge-work-plugins), the operator name goes in the Allotrope Simple Model (ASM) field `analyst`, for example "jsmith", at the `<technique>-document` level. That document holds per-run or per-sequence data, and the individual `measurement-document` entries are nested further down inside it. For a reviewer the guide names no standard field. It lists reviewer information as a custom or extension field, with "Pending" as its example value.